**`claude plugin validate`**

`claude plugin validate` checks a Claude Code plugin's manifest (`plugin.json`) and the frontmatter of its skills, and it is meant to be used before running anything:

```bash
claude plugin validate ./my-first-plugin
```

The output shows the manifest path that was checked, along with `✔ Validation passed`. When the result is `✘ Validation failed`, the command lists errors. Fix those and run the command again.